**Tracing role changes through the Compliance API**

When an admin gives a role-based access control (RBAC) custom role to a principal, the Claude Compliance API activity feed logs `rbac_role_assigned`; taking it away logs `rbac_role_unassigned`. The life of the custom role itself is tracked by `rbac_role_created`, `rbac_role_updated` and `rbac_role_deleted`. A granted role assignment appears as `role_assignment_granted` and a revoked one as `role_assignment_revoked`. A handover of the primary owner role to another member of the organization is named `primary_owner_transferred`. The feed is read with `GET /v1/compliance/activities`.

```
GET /v1/compliance/activities?activity_types[]=primary_owner_transferred
```